If a refused Claude request read nothing from the prompt cache, there is nothing for a credit to cover when it is retried on a different model. The discount is tied to cache reads alone, which is why it matters for long cached conversations and system prompts. Tokens outside the portion read from the cache keep their usual price, and so does the refusal. This limit defines fallback credit, the Messages API beta enabled by the `fallback-credit-2026-07-01` header.